A developer at an insurance broker, Samuel, is porting an upload script to his company's Microsoft Foundry resource. The original sends its key as `Authorization: Bearer ...`, and he has changed only the URL so far.

The authentication line needs to change too. On Microsoft Foundry, the Create Skill call (beta) passes the key in an `api-key` header instead of an `Authorization: Bearer` header. The URL is built from the Foundry resource name and includes an `/anthropic` segment before `/v1/skills`:

```bash
curl https://$ANTHROPIC_FOUNDRY_RESOURCE.services.ai.azure.com/anthropic/v1/skills \
    -H 'Content-Type: multipart/form-data' \
    -H 'anthropic-version: 2026-10-21' \
    -H "api-key: $ANTHROPIC_FOUNDRY_API_KEY" \
    -F 'files[]=@/path/to/file'
```

The rest of Samuel's request stays as it was: a multipart form-data body, the `anthropic-version: 2026-10-21` header, and files sent in `files[]` from one top-level directory that has `SKILL.md` at its root.